If Claude Code's first streaming attempt regularly times out and the retry then goes through, the initial wait for response headers is too short; increase `CLAUDE_STREAM_FIRST_BYTE_TIMEOUT_MS`. A different pattern arises when a proxy or gateway releases a response only after it is complete and turns end with `API Error: No response from API`. There the retry needs more time, so increase `API_TIMEOUT_MS`. Amazon Bedrock users in that situation increase both variables, because on Bedrock the retry uses the first attempt's deadline.